**The Monitor tool in Claude Code 2.1.310**

The Monitor tool and plugin monitors were added to more configurations in version 2.1.310 of Claude Code, Anthropic's agentic coding tool. The release brought both to Bedrock, Vertex, and Foundry, and to sessions where telemetry or nonessential traffic is disabled. A restriction arrived in the same change: long foreground sleeps became blocked in those settings too.